**Servers that no group policy covers in Claude Desktop 3P**

Consider a user who draws plugin marketplaces from more than one permission policy, and a server whose tool permissions none of that user's policies define. The organization-wide permissions reach such a server when at least one of the policies supplying marketplaces has left tool permissions unset. They don't extend to servers that a policy already handles. In the Enterprise Admin Console, the setting in question is **Organization plugin settings**.